Asking an agent to summarize a repository's README, or to carry out any other instruction, means addressing its session in Claude Managed Agents. The Go program builds a user message event, puts it in the `Events` slice of `anthropic.BetaSessionEventSendParams`, and supplies `session.ID` along with a context. A result and an error come back. The Anthropic Go SDK method for this, in the beta namespace, is `client.Beta.Sessions.Events.Send`, and the event stream should already be open when it runs, because earlier events are not delivered.

```go
_, err = client.Beta.Sessions.Events.Send(ctx, session.ID, anthropic.BetaSessionEventSendParams{
    Events: []anthropic.BetaManagedAgentsEventParamsUnion{{
        OfUserMessage: &anthropic.BetaManagedAgentsUserMessageEventParams{
            Content: []anthropic.BetaManagedAgentsUserMessageEventParamsContentUnion{{
                OfText: &anthropic.BetaManagedAgentsTextBlockParam{
                    Text: "Summarize the repo README",
                },
            }},
        },
    }},
})
```